**Policy review: four comments on a project meant for EFS storage**

A teammate summarized the Google Cloud policies on a project that will hold a bucket for customer-owned storage in Enterprise Frontier Safeguards (EFS, beta). Domain-restricted sharing, which limits IAM grants to the organization's members, is on.

```text
Allowed accounts:  anthropic-efs-ingest, anthropic-efs-read, anthropic-efs-verify
Added under:       constraints/iam.allowedPolicyMemberDomains
Retention policy:  constraints/storage.retentionPolicySeconds applies to the project
Perimeter:         VPC Service Controls, no ingress rule for Anthropic
```

**Allowed accounts.** Five are missing. Anthropic also uses `anthropic-efs-maintenance`, `anthropic-efs-media-erasure`, `anthropic-efs-transcripts` and `anthropic-efs-review`, and all seven Anthropic addresses end in `@anthropic-storage-us.iam.gserviceaccount.com`. The fifth is the project's Cloud Storage service agent, `service-<project number>@gs-project-accounts.iam.gserviceaccount.com`, which uses the bucket's key.

**Constraint.** The domains constraint lists whole organizations only, so single accounts do not fit in it. Either enforce `constraints/iam.managed.allowedPolicyMembers` on this project with our organization plus these accounts and then override the domains constraint, or lift the domains constraint, apply, and reinstate it. The second choice has to be repeated for any later apply that adds or replaces a grant.

**Retention and unlisted policies.** `constraints/storage.retentionPolicySeconds` must not apply here. The summary should also confirm four allowances:

* `HSM` in `constraints/cloudkms.allowedProtectionLevels`
* the bucket's region in `constraints/gcp.resourceLocations`
* 0 in `constraints/storage.softDeletePolicySeconds`
* this project in `constraints/gcp.restrictCmekCryptoKeyProjects`

**Perimeter.** Add an ingress rule that lets Anthropic's accounts reach `storage.googleapis.com` from any source. Please also verify that no IP filtering or IAM deny policy reaches those accounts.